Code that still reads Claude Platform's legacy reports can be moved over with the help of a published migration table. Authentication is another thing to settle during the move, and the credentials are listed by organization type and by platform. The destination of that migration, and the API those credentials apply to, is the Usage and Cost Analytics API, which serves usage and cost data.